`conversationId` is an OpenTelemetry option in the Anthropic PHP SDK that sets a conversation ID for a single Claude API call. It goes in that call's `requestOptions` argument, nested under the `openTelemetry` key. The example sets the ID `conv_42` on one `messages->create` request to the model `claude-opus-5-6`, where `$client` is an `Anthropic\Client`.

```php
$message = $client->messages->create(
    maxTokens: 1024,
    messages: [['role' => 'user', 'content' => 'Hello, Claude']],
    model: 'claude-opus-5-6',
    requestOptions: ['openTelemetry' => ['conversationId' => 'conv_42']],
);
```